**Q: A colleague told me Claude Academy's AI Fluency for Small Businesses course boils down to two skills, prompting and checking the output. Is that all of it?**

Your colleague named half of them. AI Fluency for Small Businesses names four skills: Delegation, Description, Discernment and Diligence. Description (communicating what you want) and Discernment (judging the response) form the Description-Discernment loop, which is the prompting and checking your colleague meant. The other two surround it. Delegation, deciding what is worth handing to AI, sets the stage before the loop begins. Diligence, which means verifying, attributing and owning the final product, closes it. Taken together, Delegation and Diligence make up what the course calls the outer loop.